An invite object returned in `data` by List Invites (`GET /v1/organizations/invites`, Claude API beta organization API) looks like the example below. Its `type` is `"invite"` and its `id` begins with `invite_`. `rbac_group_ids` is an array of strings, and `created_by` appears here as an object with `type: "user_actor"` and a `user_id`.

```json
{
  "id": "invite_015gWxCN9Hfg2QhZwTK7Mdeu",
  "accepted_at": "2019-12-27T18:11:19.117Z",
  "created_by": {
    "type": "user_actor",
    "user_id": "user_01WxYzAbCdEfGhJkMnPqRsTu"
  },
  "email": "user@example.com",
  "expires_at": "2024-11-20T23:58:27.427722Z",
  "invited_at": "2024-10-30T23:58:27.427722Z",
  "rbac_group_ids": [
    "string"
  ],
  "role": "admin",
  "status": "pending",
  "type": "invite"
}
```